**Identifying the project to tag**

A caller of Claude's Update Project Tags method needs the project's ID in hand beforehand, because none of the project tags endpoints in the Admin API returns a list of projects. Once obtained, the ID should be passed along unchanged, as an opaque string whose format the code doesn't interpret. It goes into the URL as the `claude_project_id` path parameter. These endpoints are a beta offered to eligible Claude Enterprise organizations.